A gap of $0.80 USD versus $0.02 USD shows what switching cache lifetimes mid-conversation cost in Anthropic's test on Claude Opus 5.5 with a 100,000-token prompt. The larger figure came from the first turn sent at 1 hour after the conversation had been cached at 5 minutes: the full prompt was re-written, once. The smaller figure is the input cost of an ordinary cache-reading turn. To avoid that charge on the Claude API, decide on the prompt cache duration before the first request.